**Decision guide: `Select`, `MessageSelector` or `DiffDialog`?**

Two lists in Claude Code v2.1.283 and later share the Select actions, such as `select:accept`: the message list in the rewind menu and the file list in the earlier diff viewer. The context you name in `~/.claude/keybindings.json` decides how far a new binding reaches.

**Choose `Select` when you want the key in both lists.** This context covers generic select and list components. The rewind message list and the diff file list each honor your `Select` bindings along with the default Select keys.

**Choose `MessageSelector` when only the rewind menu should change.** The context comes with no actions or defaults of its own, so you bind a Select action inside it. This file makes `o` pick the highlighted message and affects no other list:

```json
{"bindings": [{"context": "MessageSelector", "bindings": {"o": "select:accept"}}]}
```

You need no binding to reach the first or last message, since `Home` and `End` already jump there.

**Choose `DiffDialog` when only the diff viewer's file list should change.** In that list, `select:previous` and `select:next` step to the previous and next file, and `Enter` shows the selected file's diff through `select:accept`. Binding one of those actions in a `DiffDialog` block changes its key for the file list alone.

Check one condition before using `DiffDialog`. Its actions reach only the earlier viewer, which you get by disabling the `cc-plugin-diff` mod in `/plugin` and running `/diff` outside fullscreen rendering. As long as the mod stays enabled, `/diff` brings up the diff dialog instead.